A merchant's first sale could be delayed if Shopify's Claude-powered assistant Sidekick were unavailable, and Shopify takes that possibility "very seriously." For this reason, "Resiliency and uptime are so critical," according to the executive quoted on the subject in Anthropic's case study on Shopify. That executive was Andrew McNamara, who leads machine learning at Shopify as Vice-President & Head of Machine Learning.